**Q: Server-side fallback on the Claude API, fast mode request. Fallback entry with no `speed` versus `speed: "standard"`: same thing?**

No. An entry is one model in your list of fallbacks, which the API tries after a refusal. When the request sets `speed: "fast"` and the entry leaves `speed` unset, the attempt is opportunistic: it runs fast if fast mode is available on that model and its limit has room, and it runs at standard speed otherwise.

An entry with `speed: "standard"` removes that variability. The attempt runs at standard speed every time, even on a model where you have fast mode and spare capacity. Leave the field out if you want fast speed whenever it can be had, and set `"standard"` if you want that fallback attempt always at standard speed.